Kofi set up his company sign-in settings in the browser version of the MCP Inspector last month. Now he is moving to the terminal and expects to enter everything again.

The MCP Inspector TUI, the Inspector's terminal interface, reads OAuth settings from two places. Per-server fields in the catalog, the file that lists servers, are applied automatically: static client id and secret, scopes, and the enterprise-managed flag. Install-wide settings, namely the Client ID Metadata Document (CIMD) and the enterprise identity provider (IdP), come from `~/.mcp-inspector/storage/client.json`. The web client's **Client Settings** dialog writes that same file, so on the same machine Kofi's earlier settings carry over.

For a project with its own install-wide settings, he points at a different file with `--client-config` or the `MCP_CLIENT_CONFIG_PATH` variable:

```bash
mcp-inspector --tui --catalog mcp.json --client-config ./project-client.json
```